The Emails group of the Zoom Events API has two endpoints in the Zoom plugin's granular OAuth scopes reference, and both use read scopes. `zoom_events:read:list_emails_status` goes with listing the sent status of event emails, and `zoom_events:read:list_email_types` goes with listing event email types. Either scope is also listed with an `:admin` suffix. The Zoom plugin is a Claude plugin for planning, building and debugging Zoom integrations.